Anthropic's Life sciences AI adoption index page makes a claim about compliance in regulated science. It names three frameworks as examples, GxP, 21 CFR Part 11 and the EU AI Act, and says that such frameworks "set a compliance bar that most general-purpose AI deployments weren't designed to clear." The statement is about most general-purpose deployments rather than all of them.